A startup sells a Claude-powered supply-chain planning tool to large manufacturers. Its sales lead asks the developer whether Anthropic's enterprise safeguards program can appear as an option on the pricing page for every customer.

The relevant feature is Enterprise Frontier Safeguards (EFS). On December 17, 2026, it became possible for a company to offer EFS to its own customers, and offering it was in beta. Two conditions applied. The company making the offer had to be approved, and the customers receiving it had to be eligible.

A blanket option for all customers doesn't match those terms. The startup first needs to be an approved company, and even then it can offer EFS only to eligible customers. The developer should also check the list of platforms where it's available against the platform that the planning tool runs on. Anthropic's page "Offer Enterprise Frontier Safeguards to your customers" has the details.